# Prompt caching, fast mode and the advisor tool

Prompt caching lets repeated context in Claude API requests be billed at a cache-read price, which differs by model. Two other features interact with it in ways that change a cost estimate.

The first is fast mode, enabled by setting `speed: "fast"` on Claude Fable 5.2 or Claude Opus 5.5. A conversation whose `speed` value changes partway through misses the prompt cache, so the setting is best fixed at the start.

The second is the advisor tool, a beta feature that lets the model running a task (the executor) consult a stronger model. Its definition adds about 1,000 prompt tokens to each request, whether or not a consultation takes place. In a multi-turn agent loop, caching softens this: after the first request, the definition is paid for at the cache-read price. A short task that finishes in one request has no later turns in which to benefit, so the overhead weighs most there.

An unused advisor still showed up as cost in Anthropic's GPQA Diamond runs. Claude Haiku 5.5 at `medium` effort and Claude Sonnet 5.5 at `high` each had a Claude Opus 5.5 advisor, and no system prompt asked for consultations. Across 198 questions, in two runs each, neither model consulted once, yet cost per question rose 12% for Haiku 5.5 and 25% for Sonnet 5.5. An advisor that is never consulted cannot help.

The practical step is to measure the consult rate, meaning how often the executor calls the advisor, on your own tasks. If it is low, add a system prompt that asks for consultations and measure again. The prompt may change little: Anthropic's suggested wording made no clear difference for Claude Sonnet 5.5 on 20 SWE-bench Pro problems.